For reading files and images, the research agent in Anthropic's Claude Agent SDK recipes has a tool called Read. It has exactly one other tool in its architecture diagram, WebSearch, which brings the total to two. That pair is recorded in `architecture_diagram.md`, a file in the `claude_agent_sdk/research_agent` folder of the `anthropics/claude-cookbooks` repository on GitHub, where the Research Agent reaches both through its Tools node.